`data_problems_count` is a required integer on the pulse day record, the row that `morning-plant-pulse` writes for one site and one production day in Anthropic's claude-for-manufacturing plugin. It holds the count from the numbered data-problems table, which covers classes 1–5 and 8. The contract lists it in the Exceptions group alongside `exceptions`. Both sample days in the contract's worked example carry the same value:

```yaml
data_problems_count: 6
```